How can an application stop a pre-built Excel or PowerPoint Agent Skill from changing underneath it? Anthropic releases new versions of the Skills it manages as updates are made, and a Claude Messages API request that omits `version` or sets it to `"latest"` runs the newest one. For stable behavior, put an exact version in the Skill's `container` entry. Anthropic Skills identify versions by date, in the form `20251013`, whereas custom uploaded Skills use generated `skver_...` IDs.